**Effort versus model choice: a difference of scope**

Effort and model choice are both tradeoff levers on the Claude Platform, and they operate at different scopes. Effort stays inside a single model, shifting the balance of intelligence, latency and cost there. Model choice looks across the Claude model family and compares its members. Running Claude Opus 5.5 at `low` in place of its default `medium` is an effort change. Moving the same job from Claude Opus 5.5 to Claude Haiku 5.5 is a model choice. A developer can set both for each request.